The ruby-lsp plugin for Claude Code has one entry under "Requirements" in its README: Ruby 3.0 or later. The plugin, a Ruby language server that provides code intelligence and analysis, sits in the `plugins/ruby-lsp` folder of the claude-plugins-official repository that Anthropic publishes on GitHub.